Brainlabs, a media agency with offices across the US, UK, LATAM, and APAC, is one of the early customers running Managed Agents inside Notion, where the setup triggers Claude when work changes state. One such agent, called Get Stuff Done, works tickets on a Kanban-style board: a Notion agent tags a sufficiently complex task with "Claude", and the managed agent picks it up. Anthropic's case study of the agency says that, with these agents firing, Brainlabs was seeing what proactive, not just reactive, automation looks like inside a working agency.